**When does the 10-minute wait start: at save, or later?**

Later. For an Enterprise Frontier Safeguards (beta) workspace on Claude Platform, start counting when the first new object arrives under `slab/` or `safeguards-data/slab/` in your bucket. Until 10 minutes after that, send only test requests with no sensitive data.

Before the bucket selection takes effect, Sealed Safety Data (encrypted prompts, responses, and model reasoning) might go to Anthropic-managed storage, even from a new workspace. The exception is an existing workspace on **Legacy ZDR** (Legacy Zero Data Retention) receiving its first bucket.

If another workspace already writes to the same bucket, new objects don't show that your change took effect, so ask your Anthropic account team before sending real traffic.